`ErrorResponseSchema` is the Zod schema for error responses in Canopy, the JIRA-like project management app specified by `prompts/canopy/BUILD_PLAN.md` in Anthropic's archived `riv2025-long-horizon-coding-agent-demo` repository. It lives in `shared/src/schemas/common.ts` and places everything under a single `error` object. That object requires a string `code` and a string `message`, and it may also carry `details`, typed as `z.record(z.unknown())`.

```typescript
export const ErrorResponseSchema = z.object({
  error: z.object({
    code: z.string(),
    message: z.string(),
    details: z.record(z.unknown()).optional(),
  }),
});
```